An older listing in Anthropic's directory of Claude plugins and connectors, one submitted before the developer portal was available, remains unchanged if left alone. Its owner has reasons to move it: usage figures for a published plugin, a status on every submission, and new versions that get scanned and then delivered to existing plugin users after publication. All three come from moving the listing to the portal at claude.ai/directory/manage.